**Q: I block any filename containing `..` before my Claude tool writes to disk. Does that cover it?**

It covers one of three escape routes. Absolute paths and symlinks can also lead outside your project. A `path` in a Claude API tool input is model output and has to be treated as untrusted, and schema validation by itself won't examine where it points. In Python, resolve the path against a fixed root and test the result before any write:

```python
from pathlib import Path

ROOT = Path.cwd().resolve()

args = block.input
target = (ROOT / args["path"]).resolve()
if not target.is_relative_to(ROOT):
    ...  # reject the call; do not write
```

Because the comparison uses the resolved location, the same test rejects `..`, absolute paths and symlinks that leave the project root.